A customer emails a reseller's support desk quoting the number of their Zoom plan and asking what is on it. The agent handling the ticket would like the help-desk tool to fetch that one record without a search through the full list.

The Zoom Commerce API has an operation for a single record: `getSubscriptionDetails`, which gets the subscription details for a given subscription number. The number goes into the path in place of the `{subscriptionNumber}` placeholder, after the base URL `https://api.zoom.us/v2`:

```
GET https://api.zoom.us/v2/commerce/subscriptions/{subscriptionNumber}
```

It differs from `getAllSubscriptions`, at `GET /commerce/subscriptions`, which gets a partner's paid subscriptions and has no number in its path. The Commerce reference in the partner-built Zoom plugin (anthropics/knowledge-work-plugins) lists both under its Subscription tag, and it notes that scopes are set per operation and should be confirmed on the Zoom API Hub.